**Fields in the Get Federation Issuer response**

The Claude API's Get Federation Issuer endpoint returns a registered external OIDC identity provider. Its example 200 response sets `type` to `"federation_issuer"` and also includes these fields: `id`, `name`, `issuer_url`, `jwks`, `check_jti`, `max_jwt_lifetime_seconds`, `jwks_polling_disabled_at`, `poll_status`, `created_at`, `created_by_actor_id`, `updated_at`, `updated_by_actor_id`, `archived_at` and `archived_by_actor_id`. Calling the endpoint requires an OAuth access token with the `org:admin` scope, and Admin API keys are not accepted.